**Four headers that protect user data in an embedded site**

For a website embedded in an MCP App in Claude, the site's server should apply all four rules:

* `frame-ancestors`: send this `Content-Security-Policy` directive to restrict which pages can frame the site.
* `Origin`: accept a request that relies on the session cookie to change data or open a WebSocket only if this is the site's own origin.
* `Sec-Fetch-Site`: refuse a session-cookie request when this is `cross-site`, unless `Sec-Fetch-Mode` is `navigate` or `Origin` is the site's own origin.
* `Cache-Control: no-store`: return it with each response containing the user's data, including scripts and style sheets.